# Decision guide: matching outreach-composer to the owner's setup

Anthropic's small-business plugin includes outreach-composer, a skill that writes outreach sequences for a business owner to approve. Its instructions to Claude branch on the owner's settings and tools.

**Which output format?** Check `Output preference` in the `## Business context` block, as `shared/artifact-style.md` requires. A markdown file is never the default.

- With the default or a "best for skill" preference, build the visual artifact. This is a house-style HTML page holding one card per prospect or sequence, with each message in a copy block for sending by hand.
- With docx or md, deliver a DOCX or markdown file carrying the same content.
- With notion, create a page through the connector at a named destination, and never overwrite.
- With canva, create a Canva Doc through the Canva connector as a fresh, date-named design on every run, converting tables to lists.
- If Notion or Canva is preferred but not connected, use the visual artifact and tell the owner that this is the reason.

Whatever the format, the recap and approval question remain in chat.

**One email, with Mailchimp connected?** Keep it away from the campaign planner, which the skill says refuses single campaigns and builds only email-plus-SMS-plus-social plans. Write the email in the owner's voice, save it as content, and do not report a refusal as a failure.

**Where do recipients come from?** Use the CRM or the owner's own file. Mailchimp's audience list is presumed unavailable unless a call actually returns it.

**The owner wants a tool that isn't connected or listed?** Offer `build-connector`. It looks in the connector directory first and goes through Zapier otherwise, never hand-building against a raw API. The same approval gates apply to the added tool.